**Do I need separate code paths for the different reasons a plugin request gets a 429?**

One path is enough. The Claude Enterprise Plugins API returns `429 Too Many Requests` in three cases:

1. The request exceeds a rate limit.
2. The service briefly has no capacity for another upload, served-version change, or marketplace validation.
3. The request is an upload and your organization has exceeded its content-scan rate.

The remedy is identical for all three. Read the `retry-after` header, wait that many seconds, then retry. Because of the second and third cases, you can see a `429` even while your request count is below the per-minute limits.